**I want to limit a Managed Agents session to five dollars. Do I set the budget amount to "5"?**

No. The amount is in cents, so $5 is `"500"`, and `"5"` would be five cents.

In Claude Managed Agents, the optional `budget` object on session creation sets a hard dollar cap on the session's spend. Its shape is `{type: "limit", max_list_cost: {amount, currency}}`. When the cap is reached, the session pauses in the `idle` status.

Timing matters with this field. A budget can be changed or removed after the session exists, but it can never be added to a session that was created without one. If you might want a cap, include `budget` in the creation request and adjust it later.